**We ship one `managed-mcp.json` to everyone and rely on `allowedMcpServers` to hide some of its servers. Will upgrading Claude Code change that?**

Yes, so prepare before users move off v2.1.304 or earlier. Servers in `managed-mcp.json`, the administrator-deployed MCP server file, that your allowlist currently blocks can start loading without any notice:

- **From v2.1.259**, servers that use no `${VAR}` expansion load.
- **From v2.1.305**, servers whose expansion appears only in `env` load too.

First work out which servers in the file your `allowedMcpServers` list is blocking. Then either add them to the `deniedMcpServers` list in managed settings, or give each user group its own `managed-mcp.json` file.